**So California's privacy law doesn't cover every business that has data on Californians; there are thresholds. Does Anthropic's legal plugin agree?**

Yes. According to the `compliance-check` skill in Anthropic's Legal Productivity Plugin, the CCPA/CPRA (California Consumer Privacy Act / California Privacy Rights Act) applies to businesses that meet two conditions. They collect personal information of California residents, and they meet revenue, data volume or data sale thresholds. Collecting residents' information is only one half of the scope as the skill describes it. The skill warns that regulatory requirements change frequently and says always to verify current requirements with authoritative sources; it does not provide legal advice.